The MCP gateway, in Anthropic's article "Don't let infrastructure slow down your agent build," is a single authenticated endpoint placed in front of the MCP servers an agent uses to reach company systems. The week-one request for it is one endpoint for all systems, with a separate service identity and route for evals and for production. Platform and security teams usually own it. Designing authentication and opening a network path to private systems can slow it down.